A bookkeeper at a small trading firm once told TRES Finance exactly which purchase lots a certain sale should draw from. The partners have since changed their minds, and she wants those hand-picked choices gone.

What she set up are spec-ID rules, which override the default costing strategy (such as FIFO) for a specific disposal. The tres-cost-basis skill, part of the TRES Finance plugin for Claude Code, removes them with one GraphQL mutation:

```graphql
mutation DeleteSpecIdRules($subTransactionId: ID!) {
  deleteSpecIdRules(subTransactionId: $subTransactionId) {
    success
  }
}
```

The only argument, `subTransactionId`, is typed `ID!`, so it is required. The mutation returns a single field, `success`. Because this is a write, the skill has Claude confirm with her first and remind her afterward that cost basis must be recalculated.